Reproducing a complaint from a climbing gym's members means running the booking assistant exactly as it stood in its first revision. The developer needs to name both the agent and that revision when starting a run from the terminal.

In the `ant` CLI, sessions are a beta resource, created with `ant beta:sessions create`. The `--agent` flag takes a structured value that holds the type, the ID and the version, while scalar fields get plain flags:

```bash
ant beta:sessions create \
  --agent '{type: agent, id: agent_011CYm1BLqPXpQRk5khsSXrs, version: 1}' \
  --environment-id env_01595EKxaaTTGwwY3kyXdtbs \
  --title "CLI docs test session"
```

The value above uses the relaxed YAML-like syntax, where keys are unquoted and quotes around strings are optional. Strict JSON is accepted as well. The developer swaps in the gym's own agent and environment IDs, and the `beta:` prefix supplies the `anthropic-beta` header automatically.